**Must I move cache markers by hand as a conversation grows?**

*Python, Claude API. Tracking breakpoints every turn sounds tedious.*

No. For multi-turn conversations, begin with automatic caching, which manages breakpoints for you. One top-level `cache_control` field puts the breakpoint on the last cacheable block and moves it forward as the history grows:

```python
client = anthropic.Anthropic()

response = client.messages.create(
    model="claude-opus-5-6",
    max_tokens=1024,
    cache_control={"type": "ephemeral"},
    system="You are a tutor for high-school chemistry.",
    messages=[{"role": "user", "content": "What is a mole?"}],
)
```

Explicit block-level breakpoints, where `cache_control` goes on individual content blocks, are the choice when parts of the prompt change at different frequencies. A course syllabus that rarely changes and lesson notes that change daily are an example: breakpoints let you cache them as separate prefix sections.